Mateo built a pipeline that drafts marketing copy with several LLM calls, and now his manager wants something similar for the team's technical documentation. He assumes he has to start a new codebase.

If his pipeline follows the orchestrator-workers pattern from the Claude Cookbook's Python recipe of December 19, 2024, he mostly needs new prompts. In that pattern one LLM, the orchestrator, analyzes a task and delegates subtasks to worker LLMs. The recipe lists two benefits that apply here. The first is adaptability: the orchestrator works out the best approach for each unique input, so nobody hardcodes the breakdown. The second is flexibility: changing the prompts is enough to carry the pattern to another domain. Mateo rewrites the prompt given to the orchestrator and the prompt given to the workers so that they describe documentation, and the two-phase structure of planning followed by execution stays as it is.